"Discernment for user experience", a lesson in Claude Academy's "AI Fluency for Builders" course, lists four criteria for evaluating an interface built with AI. They are Clarity & Mental Model, Information Hierarchy, Accessibility, and Feedback & Error Handling. Each criterion is posed as a question, and the set accompanies the lesson's exercise, in which learners rebuild a clinic app with AI and critique the result.